When trimming a continue request in a message thread (beta, Claude Messages API) down to its new messages, it is tempting to drop all configuration. MCP connection details and the container reference have to stay, because the API never saves the server URLs, their tokens or the container `id` with the thread. Resend `mcp_servers` and `container` on every request that uses them. Keep `mcp_servers` the same each time, authorization tokens aside, along with the `skills` in `container`.